**Five mistaken beliefs about MCP tunnel security in Claude Enterprise**

*"One encryption layer does all the work."* A request through an MCP tunnel has three separate protections. The tunnel client's outbound TLS connection is authenticated with a connect token, so clients that lack a valid token don't receive the tunnel's requests. The TLS session from Anthropic to your proxy keeps the networks and systems in between from reading or altering MCP payloads. OAuth sign-in on every MCP server blocks unauthorized tool use by traffic that has already arrived at the server.

*"Only Anthropic can talk to the proxy."* The proxy, which decrypts requests and forwards them to MCP servers, never authenticates its caller. A process in your own network that can reach the proxy can reach the MCP servers behind it too.

*"The tunnel decides which members get which server."* Claude can call a route, the proxy's forwarding path to a server, on behalf of any member. A limit on membership has to be applied on the MCP server.

*"Traffic stays encrypted up to the MCP server."* The TLS session ends at the proxy. With an `http://` route, the remaining hop to the server is unencrypted. A network that needs encryption there should use `https://` routes, and those require a certificate authority (CA) setting in the proxy settings.

*"Nothing outside Anthropic's end of the tunnel can see tool data."* Between a member's app and Anthropic, the content delivery network (CDN) can read tool arguments and results. Credentials that you send to Anthropic, such as an OAuth client secret or a token for an MCP server, are readable by the CDN as well.